If a Model Context Protocol (MCP) client called other servers' tools on its own while handling sampling (a server's request for model output), the requesting server might want a say in it. Such cross-server calls were flagged as having high potential for privacy leaks or abuse, and were likened to the possible intent of the `includeContext` values thisServer and allServers. As a hypothetical, out-of-scope control, SEP-1577 (created 2025-09-30) suggested `allowImplicitToolCalls`:

```typescript
CreateMessageRequest.params.allowImplicitToolCalls = "none" | "thisServer" | "allServers"
```